**I blocked a host in my Claude Tag Bundle, yet Claude still opened a page on it with the fetch tool. What did I miss?**

The environment. In an Anthropic-hosted environment, fetch tool pages and plain HTTP requests aren't covered by domain entries. The environment's network access setting controls them, so a block entry by itself leaves that route open whenever the environment permits the host. To close it, keep your block entry for traffic going through Agent Proxy and also use an environment that doesn't allow the host. Block entries are managed with the Claude Tag API, which is in beta and available only to Claude Enterprise organizations.